An architect listing the guarantees behind a Claude integration with private Model Context Protocol (MCP) servers would find two gaps. On the network side, the transport relies on a third party, Cloudflare, which promises no availability for it. On Anthropic's side, there is no uptime, support or continuity commitment, and the feature can be changed or ended at any time. These are the "as-is" terms of MCP tunnels on Claude Platform during research preview.